`disabled_reason` is a read-only String attribute of `anthropic_beta_organization_webhook`, the Anthropic Terraform provider's resource for a webhook endpoint owned by the organization. It states why Anthropic disabled the endpoint automatically. The attribute is an empty string in two cases: when the endpoint is enabled, and when the user was the one who disabled it.